**Q: Already turned off web fetch for my Go managed agent. Is there a matching toggle for search?**

Yes, and it has the same shape. Web search gets its own `Configs` entry on the agent toolset in Claude Managed Agents (beta), using the `OfWebSearch` variant with `anthropic.BetaManagedAgentsWebSearchToolConfigParams`. A GitHub assistant that connects to GitHub's MCP server can switch off both web tools side by side:

```go
Configs: []anthropic.BetaManagedAgentsAgentToolConfigParamsUnion{
    {OfWebFetch: &anthropic.BetaManagedAgentsWebFetchToolConfigParams{Enabled: anthropic.Bool(false)}},
    {OfWebSearch: &anthropic.BetaManagedAgentsWebSearchToolConfigParams{Enabled: anthropic.Bool(false)}},
},
```

`Configs` belongs to `anthropic.BetaManagedAgentsAgentToolset20260401Params`, where it holds settings for individual tools. You don't remove the toolset to do this: the `OfAgentToolset20260401` element remains in the agent's `Tools` slice, next to the `OfMCPToolset` element for GitHub, with those two tools marked as disabled.